**Saving a memory entry without #**

Users who want to record a quick memory entry in Claude Code ask Claude to edit their CLAUDE.md, since the # shortcut that once did this job has been taken out. A 3x improvement in memory usage for large conversations came at the same time as that removal. The release responsible for both was Claude Code 2.0.70.